**Q: I had Claude set up a recurring task from our chat. It'll check with me before using any tools, right?**

Not by default. When Claude creates a scheduled task for you, the task starts in the Auto approval mode if your organization allows that mode, and runs in Auto use tools without asking first. To change this, edit the task and switch its approval mode to Manual.

The labels read differently in the legacy interface, where the message box shows **Chat** and **Cowork**: Manual appears as **Manually approve**, and Auto appears as **Automatically approve**.